After condensing forty messages into a recap, the developer of a grant-finding assistant keeps the recap and the last few exchanges. To tell `claude-sonnet-5-6` how much allowance is left, they subtract every token used since the job began. Claude then wraps up with programs still unchecked.

The subtraction double-counts. With task budgets (beta, header `task-budgets-2026-03-13`), `task_budget.remaining` carries an advisory token allowance across a compaction done by the client. The spent figure behind it is the usage of all messages removed from the history so far, and nothing more. Anything still in the messages being sent must be left out, including the recap the developer added, because the server counts those tokens itself.

In Python the calculation is `"remaining": total - tokens_spent_so_far`, where `tokens_spent_so_far` sums the discarded messages only. The retained exchanges and the recap contribute zero to it.